# Which configuration keys still count under Unified Claude in Claude Desktop on 3P

Unified Claude is the single **Claude** tab in Claude Desktop on third-party platforms (3P) that holds both quick chats and longer agentic tasks. A task is a conversation in that tab in which Claude has more tools than in a chat, such as creating and changing files in folders the user attaches. The `desktopHome` key controls the tab: `standard` turns Unified Claude on, and `off` turns the Claude tab off.

Three keys lose their effect once `desktopHome` is in charge: `chatTabEnabled`, `chatAdvancedFileAnalysisEnabled`, and `coworkTabEnabled`. Claude Desktop ignores them whenever the configuration sets `desktopHome`, and it makes no difference whether the value is `standard` or `off`. They are also ignored while Unified Claude is on by default, which is the case in current versions when `desktopHome` is unset.

The rest of the configuration keeps working. Code stays separate from the Claude tab, and `isClaudeCodeForDesktopEnabled` continues to control it.

Limits on what Claude may do inside a task come from a different group of settings, including these four:

- `disabledBuiltinTools`
- `builtinToolPolicy`
- `allowedWorkspaceFolders`
- `scheduledTasksEnabled`

Shell access is a typical example. Adding `"Bash"` to `disabledBuiltinTools` stops Claude from running shell commands. The entry is not confined to the Claude tab: it takes effect in Code sessions as well, so Code users lose shell commands along with task users.